**Keeping the `jp` prefix while changing Opus versions**

Code that builds Amazon Bedrock model IDs with the `jp` routing prefix cannot assume every Claude Opus version accepts it. Anthropic lists `global`, `us`, `eu` and `au` without `jp` for Claude Opus 5 (`anthropic.claude-opus-5`) and for Claude Opus 4.6 (`anthropic.claude-opus-4-6-v1`, note the `-v1` ending). Between those two versions sit models that add `jp` to the other four prefixes: Claude Opus 4.7 (`anthropic.claude-opus-4-7`) and Claude Opus 4.8 (`anthropic.claude-opus-4-8`). AWS's Anthropic model cards may show later additions.